**Q: I heard an always-on agent's memory can be cleaned up by reviewing old sessions, separately from what it saves while working. Is that right?**

Yes, and the technique is called dreaming. Anthropic's guide "Building always-on agents" distinguishes it from the memory an agent saves during a run, meaning during one of its brief periods of work. Dreaming is an optional addition that reviews past sessions, which are the transcripts of messages and tool calls, in order to curate memories. According to the guide, it can replace outdated entries and find patterns that only show up across many runs. Anthropic's post on agent memory covers the topic in more detail.